Agents can work across an organization, with access that is visible to and controlled by its security team, when their platform issues each of them a grant under an open OAuth-based standard. For long-running agents that need to reach MCP servers, this removes stored API keys, since Claude Managed Agents issues the grants from a credential vault (in private beta as of December 8, 2026). The grants are called Workload Authorization Grants, or WAGs.